**I'm new to Anthropic's lineup. Which Claude products does it point startup founders to?**

Anthropic's page for Claude Startups, its program for early-stage founders, presents three products. The Claude API lets a startup add Claude models with a single integration. Claude Code is for shipping software: you describe what you need, and it works across your code to build, debug, and ship it. Claude Managed Agents is for creating your own production agents with MCP, code execution, and tool use. Anthropic describes these products together as giving startups what they need to build an idea and support a team.